After a merger, a systems administrator is asked to take stock of who and what touches the company's cloud software: people, logins, applications, machines and any AI agents in use. The company runs Reco, so he checks what the Reco connector for Claude can enumerate.

Reco's MCP server, which connects Claude directly to a Reco tenant, includes thirteen tools for identities, apps and assets:

```
list_identities
list_accounts
list_groups
list_apps
list_app_instances
list_apps_comments
list_saas_to_saas
list_ai_agents
list_integrations
list_devices
list_files
list_ip_addresses
list_external_business_units
```

The first three names concern people and their access, and the next three concern apps, their instances and comments on them. The remaining names refer to SaaS-to-SaaS, AI agents, integrations, devices, files, IP addresses and external business units. How complete his inventory is depends on his credential: Reco's listing says access never exceeds what the credential, whether OAuth or a scoped API key, is already authorized to see.